Support staff at a parking-permit service ask which browser step failed in a given run, and the Python agent's logs can't tie a line to a particular call from Claude.

A hook on the driver gives each line an ID. In the beta browser toolset of Anthropic's Python SDK, the override's signature is `execute(self, context, name, input)`:

```python
class TaggedBrowser(MyBrowser):
    def execute(self, context, name, input):
        call_id = context.tool_use.id if context.tool_use else "-"
        result = super().execute(context, name, input)
        log.info("%s %s done", call_id, name)
        return result
```

`context` carries the call's ID, and the conditional falls back to `"-"` when `context.tool_use` is missing. `name` identifies the member, meaning the browser action, such as `"get_page_text"`. `MyBrowser` and `log` are the team's own. Members that `MyBrowser` can't serve need turning off with `configs`, since the override makes every member count as implemented.